Findings are scattered across chat threads for a bakery's wholesale-order parser, and the developer needs one document on its Claude API costs that a partner can follow. A cost-optimization report has six sections in a required order:

1. Starting assumptions: scope, quality bar, baseline, platform, and pages fetched with dates
2. Token profile
3. Ranked shortlist
4. Proposed changes
5. Levers skipped, and why
6. Next step or approvals needed

The shortlist table has required columns: `Lever | Type (free win / tradeoff) | Savings ceiling | Data source (measured / usage logs / code estimate)`. It is captioned "ranked by savings ceiling, not application order." Beyond the section order and those columns, the format is flexible, so she can keep the write-up brief for a small job. She cannot move the proposed changes ahead of the token profile.